Halfway through an agent loop on the Claude API, it may seem sensible to raise or lower the token allowance that the model is pacing itself against. Doing so invalidates the prompt cache. Choose the number before the task begins, send it with the opening request, and leave it alone. This set-once rule governs task budgets, which are in beta and not offered on every current model.